The assistant-ui × Claude Managed Agents quickstart, found at `managed-agents/assistant-ui` in the GitHub repository anthropics/claude-quickstarts, keeps all conversation state in the Managed Agents session. It has no database, no message store and no in-memory transcript. The sidebar is the result of `sessions.list()`. Opening an old chat replays `sessions.events.list()`, and the live chat is the same reducer folding the tail of the event stream. Because the transcript never lived in the app, restarting the dev server mid-conversation and reloading the page brings it back.